For three months, Kwame has been fixing bugs in Model Context Protocol (MCP) repositories, and he wants to help sort incoming issues. Two colleagues at his own company already hold MCP roles and have offered to vouch for him.

The role he wants is Member, which grants GitHub organization membership and triage rights. His two colleagues are not enough on their own. MCP requires sponsorship by 2 Members or Maintainers from different organizations, or by 1 Core Maintainer or Lead Maintainer. Kwame can pair one colleague with a Member or Maintainer from another organization, or he can find a single Core or Lead Maintainer to sponsor him. Approval works by no-objection: the nomination is approved when existing Members raise no objection within 7 days. He also needs two-factor authentication enabled on GitHub and several contributions, including at least one merged pull request or accepted contribution.